**Same failure, two different endings**

A fashion retailer's agent writes size guides for 600 products. On Monday one worker failed and the whole job reported an error. On Tuesday a worker failed and the job reported a normal finish.

Both endings are valid for a workflow run in Claude Managed Agents (beta). A workflow is a program that the agent writes to run many agents, each in its own thread, and the program decides what a failure means. If a thread fails or can't be created and the workflow lets that end the run, the `result` is an `error` with `program_error`. Otherwise the run can still end with `{"type": "completed"}`, which says only that the workflow finished running, not that the work passed.

To find Tuesday's missing guide, the developer reads the events of each of the run's threads, the ones whose `session.thread_created` event had the run's `workflow_run_id`.